**Asking Claude API for a conversation summary at a moment you pick**

Sometimes an application wants to decide for itself when a long chat gets condensed, for instance between two turns. The way to do that is to send one additional request holding the messages so far and mark it as a summary request. The Claude API calls this compaction on demand, a beta feature switched on by `compact-2026-09-04` and the parameter `compaction={"type": "summarize"}`. In the Python function below, `shared` is a dictionary of the conversation's other request settings.

```python
def summarize(shared, messages):
    return client.beta.messages.create(
        **shared,
        messages=messages,
        betas=["compact-2026-09-04"],
        compaction={"type": "summarize"},
    )
```